**Q: Which Go SDK version has async tools, and what names should I look for?**

A: Async tools arrived in version 2.20.0 of the Anthropic Go SDK (anthropic-sdk-go), released on 2026-12-09, together with custom tool policies for Managed Agents. Three additions made up async tools: a `status` field on tool results, a tool named `wait_20261101`, and `capabilities.async_tools`. Claude Managed Agents gained two things in that release. Sessions and deployments received `async_tools`, and custom tools received `permission_policy`. The two Managed Agents fields sit on different objects, so look for `permission_policy` on the custom tool and for `async_tools` on the session or the deployment.